**Foundation phase: implementation tips**

For Foundation, the opening phase of a Claude for nonprofits rollout, the admin guide gives several tips about people and communication. An organization identifies an implementation leader, who completes adoption training. Challenges are acknowledged early, and communication stays open. Slack or Teams channels and office hours are established, with designated ownership. Admins also bookmark the Claude help center for technical support.